`Aggregate()` suits one need and an aggregator suits another when consuming a Claude API C# SDK stream. If only the finished `Message` matters, one line is enough:

```csharp
Message message = await client.Messages.CreateStreaming(parameters).Aggregate();
```

If the events must be handled too, the code passes a `MessageContentAggregator` to `.CollectAsync(aggregator)`, loops over the events and calls `aggregator.Message()` at the end. Streams from `client.Beta.Messages` use `BetaMessageContentAggregator` for this. Applying both techniques to one stream is an error, as every pass over the stream sends another request.